**Q: I'm new to the memory tool. When Claude asks to save or look up a note, does that happen automatically, or does my code have to do something?**

Your code does the work. In the Python agent loop from the Claude Cookbook context engineering notebook, the memory tool (`{"type": "memory_20250818", "name": "memory"}`) produces a `tool_use` block named `memory`, and the application routes its input to a handler object:

```python
for call in tool_calls:
    if call["name"] == "memory" and memory_handler is not None:
        result = memory_handler.handle(call["input"])
    else:
        result = execute_research_tool(call["name"], call["input"], notes)
    tool_results.append(
        {"type": "tool_result", "tool_use_id": call["id"], "content": result}
    )
```

Whatever `memory_handler.handle` returns is sent back to Claude as a `tool_result`, exactly like the output of `read_file` or any other tool in the loop.